`web_search`, listed in the Claude Office add-in's `disabled_features` key, removes the native web_search and web_fetch server tools along with the web-search toggle that users see. Those tools' queries otherwise egress to Anthropic's third-party search provider. Code execution keeps working. The slug can be paired with `mcp_servers`, the key listing customer-hosted MCP servers, to substitute an in-network search tool; according to the claude-for-msft-365-install plugin's documentation, the model uses the attached tool once native search is disabled.

```bash
disabled_features='web_search'
```